# Three initial events compared: `system_message`, `user_message` and `user_define_outcome`

A deployment made with the Anthropic Terraform provider's `anthropic_beta_deployment` resource (public beta) is a configured instance of an agent, and every session created from it receives the events in `initial_events` immediately after creation. The list takes at least 1 event and at most 50. Its schema offers three optional event attributes, which differ in what they can carry.

| Event | Attributes | What it carries |
|---|---|---|
| `system_message` | `content` | System content blocks to append, text only |
| `user_message` | `content` | Blocks built from `document`, `image` or `text` |
| `user_define_outcome` | `description`, `max_iterations`, `rubric` | A task specification and how to grade the result |

The two message events look alike, since each has a `content` list, but their blocks follow different rules. Within a `system_message`, every block requires a `text` object, and the `text` string inside that object holds the words. No image or document attribute exists there. Within a `user_message`, `text` is one optional choice among three, beside `image` and `document`.

```terraform
initial_events = [
  {
    system_message = {
      content = [
        { text = { text = "Write reports in markdown." } },
      ]
    }
  },
  {
    user_message = {
      content = [
        { text = { text = "Compile yesterday's orders into report.md." } },
      ]
    }
  },
]
```

`user_define_outcome` has no `content` list of blocks. Its `description` states what the agent should produce, its `rubric` explains how the outcome is graded, and `max_iterations` bounds the eval→revision cycles. Each of the three may be omitted.